A tooling developer is building a small status panel for Claude Code runs launched from a script. His current trick is to guess what the session is doing from gaps between output lines, and the guesses are often wrong.

Claude Code can report its state directly. Setting `CLAUDE_CODE_EMIT_SESSION_STATE_EVENTS` to `1` adds `session_state_changed` messages to the message stream, and each one carries the session's state. His panel can read those messages instead of inferring anything from timing.

The messages appear only when Claude Code runs through the Agent SDK, or from the command line with all three of `--print`, `--output-format stream-json`, and `--verbose`. His script uses the command-line route:

```bash
export CLAUDE_CODE_EMIT_SESSION_STATE_EVENTS=1
claude --print --output-format stream-json --verbose
```

An application built on the Agent SDK meets the requirement without those flags.